**Keeping `Host` and `Origin` checks on in a deployed Python MCP server**

Changing `host` in `mcp.run` without further configuration leaves a Python Model Context Protocol (MCP) server checking neither the `Host` header nor the `Origin` header. To keep both checks, list what the server accepts. Origins include their scheme, as in `https://app.example.com`. Hosts have to match the `Host` header exactly, including any port, and the suffix `:*` allows every port, as in `mcp.example.com:*`. These lists are `allowed_hosts` and `allowed_origins` on a `TransportSecuritySettings` object from `mcp.server.transport_security`, given to `mcp.run` as `transport_security`.